A Claude API SDK that can't see a fresh `ant auth login`, or that picks up an earlier one, may be looking in another folder than the `ant` CLI. On Windows this affects PHP SDK versions below 1.11.0. On Linux and macOS it affects the Python, Java, Ruby and PHP SDKs, which look in `~/.config/anthropic/` while `ant` switches to `$XDG_CONFIG_HOME/anthropic` if `XDG_CONFIG_HOME` is set.